After copying an example transcript-storage class into her logistics app and editing it heavily, Priya is writing spot checks by hand and can't tell whether she has broken something the SDK relies on.

The Claude Agent SDK for TypeScript examples include a ready-made check for any `SessionStore`, the adapter that stores session transcripts in a backend. It is a 14-contract behavioral conformance suite in `examples/session-stores/shared/conformance.ts` of the `anthropics/claude-agent-sdk-typescript` repository. The reference S3, Redis and Postgres adapters all pass it, and it serves equally for a copied adapter or a newly written one.

Priya's project uses Jest, which is fine: the suite works with bun:test, Vitest, Jest or node:test, and she passes in her runner's `test` function.

A pass proves correctness, not resilience. She still has to load-test the adapter at the throughput she expects.